Priya runs IT for a logistics firm of several hundred people. Every week someone asks her how to hook Claude up to a work tool, and she wonders whether she can set this up centrally using the sign-in system the company already has.

On June 18, 2026, Anthropic announced enterprise-managed authorization for Claude, in beta. It lets admins provision MCP connectors for the whole organization through their identity provider (IdP), the system that holds employee logins, groups and roles. Okta is the first identity provider supported, and Priya's firm uses Okta. An admin authorizes a connector once, and teams get access on first login through their IdP groups. The beta is on Team and Enterprise plans, and Priya's company would need to apply for access.